Month-end reporting takes Amara, a demand generation manager, most of a day because her figures are scattered: contacts and campaigns, in-product behavior, search rankings, rivals' traffic and results from several platforms.

Five of the MCP servers that Anthropic's Marketing plugin works with deal in this kind of data. An MCP server is the plugin's connection to an outside tool. HubSpot is for pulling campaign data, managing contacts and tracking marketing automation. Amplitude supplies product analytics and user behavior data for performance reporting. Ahrefs is for SEO keyword research, backlink analysis and site audits. Similarweb is for competitive traffic analysis and market benchmarking. Supermetrics pulls marketing data from multiple platforms for analytics and reporting.

When Amara's director asks how the site's traffic compares with the market, the matching connection is Similarweb. A question about backlinks points to Ahrefs.